The `modernize-brief` command of the code-modernization plugin sets three overrides to the leaf-first ordering (libraries before apps) of an uplift, a same-stack version bump. The first reads: "The test harness is a prerequisite, not a leaf." If the delta catalog, `DELTA_CATALOG.md`, shows that the test framework or runner does not support the target, migrating it is Phase 1 by itself. The examples given are NUnit 2 or MSTest v1 on modern .NET, JUnit 4 without the vintage engine, and `nose` on Python 3. The uplift command re-applies all three overrides at execution, and the two commands must never disagree.